A messaging administrator named Rosa supports two customers, one on a US Gov DoD tenant and one on GCC High. Both want Claude in Outlook, and she needs the exact build command for each.

The claude-for-msft-365-install plugin's `build-manifest.mjs` script builds the DoD Outlook manifest like this:

```bash
node "${CLAUDE_PLUGIN_ROOT}/scripts/build-manifest.mjs" outlook manifest-outlook.xml \
  <provider keys> entra_sso=1 graph_client_id=<your-app-guid> graph_cloud=us-gov-dod
```

The GCC-High manifest uses the same command without `graph_cloud`:

```bash
node "${CLAUDE_PLUGIN_ROOT}/scripts/build-manifest.mjs" outlook manifest-outlook.xml \
  <provider keys> entra_sso=1 graph_client_id=<your-app-guid>
```

Both pass `graph_client_id`, the customer's own Entra app, because Anthropic's multi-tenant app exists only in the commercial cloud. Only DoD names its cloud, because DoD shares an authority host with GCC High and the add-in's auto-detection would otherwise pick GCC High. In both commands, `<provider keys>` stands for the settings of the cloud that serves the model.